A `reference.md` file is a side file that can sit next to `SKILL.md` in a Claude Code skill folder. It holds detailed material, and `SKILL.md` links to it. Claude reads `reference.md` only when the task calls for that level of depth. Moving the detail there lets `SKILL.md`, the skill's main file with its name, description and procedure, stay short.